**`filesystem.denyRead` and `credentials.files` on Windows in Anthropic Sandbox Runtime**

`filesystem.denyRead` and `credentials.files` are the settings that restrict the profile read grant for one session of Anthropic Sandbox Runtime (srt) on Windows, where support is in alpha. The profile read grant is the recorded permission that lets sandboxed commands read listed parts of the user's profile. Entries in either setting apply on top of that grant. `credentials.files` entries with `mode: "mask"` are included, because on Windows a masked file is unreadable.